**Q: Am I right that every model from `anthropic_models` has the same capability keys, even for features it doesn't support?**

Yes. In the Anthropic Terraform provider, each item from the `anthropic_models` data source has a `capabilities` object that maps capability names to their support details, and keys are always present for all known capabilities. Those keys are `async_tools`, `batch`, `citations`, `code_execution`, `context_management`, `effort`, `image_input`, `pdf_input`, `server_tools`, `structured_outputs` and `thinking`.

Because of this, the presence of a key tells you nothing about whether the model has the feature. Look at the details under the key instead. For example, `batch` and `citations` each contain a Boolean named `supported` that says whether the model supports that capability.